**Q: Where did my Claude Design window go? It always popped out as its own window in Claude Desktop, and now I can't get it back. Is my install broken?**

Your install is fine. Claude Desktop v20.3155.1, released on 2026-12-24, removed the separate Claude Design window. From that version on, a link to Claude Design opened the Design page inside Claude's main window, or opened it in your browser.

The same notes covered v20.3155.0, published earlier on 2026-12-24, and the update v20.3155.2 from 2026-12-28, so the standalone window was gone in those builds as well. This was listed as a general change to the app. When you follow a Claude Design link, look for the Design page in the main Claude window or in a browser tab.